**Q: Resumable Messages, Claude Models on Google Cloud (Anthropic managed). What should `server_timeout_minutes` be?**

Pick an integer from 15 to 29. The field sets how long the API works on one request. It generally accepts 15 to 60, and the timeout defaults to 60 minutes, but requests on this platform can end after 30 minutes with no resumption token to continue from. A value below 30 lets the turn pause first.

Send the `resumption-2026-10-08` beta header, since Resumable Messages is in beta, and put the field at the top level of the request body. This fragment shows only that field:

```json
{
  "server_timeout_minutes": 29
}
```

A request that reaches this limit ends in a 200 response with `stop_reason: "server_timeout"`, sometimes earlier than the value you set. If that response has a token, resume it the way you resume a `max_tokens` stop.